Thirty days is the limit for backend storage of what a user sends to Claude from Word and what Claude generates in reply, counted from receipt or generation. Some cases fall outside that limit, and Anthropic lists them in the privacy article titled "How long do you store my organization's data?". Deletion is followed by a cache period lasting a number of hours, so that context from recently closed documents remains reachable. These retention rules cover the Claude for Word add-in.